When logins to Claude through Microsoft Entra ID fail, the most common cause is that single sign-on (SSO) and SCIM provisioning are drawing a person's email from different Entra attributes. SCIM is available on Enterprise plans and eligible Console organizations, and those setups need the SCIM email mapping and the SSO email claim to point to one field, typically `user.mail`. The Claude Help Center covers troubleshooting in "Microsoft Entra ID SSO/SCIM email mismatch".